Adding one more document or message to a prompt for Claude has a cost, because each addition shifts other material further toward the middle of the context window. Large language models tend to miss what sits there, so piling on context does not always improve an answer and can make it worse. That middle region is called the attention dead zone, and it explains why the advice to simply supply more context sometimes fails.